"RAG and Agentic Search" is one part of the Claude Academy course "Building with the Claude API". RAG stands for retrieval-augmented generation, and this part serves as an implementation guide for RAG systems meant for production. The topics it covers are text chunking, embeddings, hybrid search with BM25 and multi-index architectures. Claude Academy has flagged the course as retiring soon.